Tomasz maintains a billing service and keeps a text file of reminders that he pastes into every Claude Code session: house conventions, a test run that must never be skipped, and a request for a second look at each change. He wants something sturdier than pasting.

Claude Code can be extended in five ways: skills, hooks, MCP, subagents, and plugins. Three of them match his file.

His conventions suit a skill, which is a written instruction that Claude reads and decides how to apply, so compliance isn't guaranteed. The mandatory test run belongs in a hook, because Claude Code itself applies a hook instead of leaving it to the model; a `Stop` hook can send Claude back to work. The second look fits a subagent, which Claude delegates to and which can review independently, at the cost of extra tokens. MCP and plugins are the two remaining options.